To learn whether a customer's own bucket is really receiving objects under Enterprise Frontier Safeguards on Claude Platform, the two parties split the work. It is the customer who inspects the Amazon S3 or Google Cloud Storage bucket for new objects, and on Google Cloud Storage they look in their own folders. What triggers the check is a set of test requests that the serving company sends, with the customer's user profile ID, through the linked workspace ahead of real traffic.